**I run research across several products and care more about analysis than launching tests. What does the TheySaid plugin give Claude for looking at projects and slicing results?**

The TheySaid usability-testing plugin in the Claude marketplace lists a dozen project and analysis tools. Those named for projects are `list_projects`, `project_overview`, `project_stats`, `project_estimated_duration` and `cross_project_comparison`. For breakdowns, questions and responses there are `channel_breakdown`, `question_breakdown`, `get_question` and `recent_responses`. The set is rounded out by `generate_chart`, `flag_result` and `insight_video_metadata`. They line up with what TheySaid says the plugin lets you do in the conversation: explore results and themes, compare across projects, and dig into individual responses.